The dependency clause in the recommended verification paragraph for Claude Sonnet 5.5 coding system prompts covers the case where declared packages are all that blocks a check. It directs the model to the project's own package manager and lockfile, rules out sudo and the system package manager, and yields to an instruction not to install. The clause reads:

```text
if all that is missing is the project's declared dependencies, install them with its own package manager and lockfile (for example, npm install or pip install -r requirements.txt), never through sudo or the system package manager, unless told not to.
```